**Briefing: the Serena plugin**

*What it is.* Serena is a plugin listed in the Claude plugin marketplace. It is an MCP (Model Context Protocol) server, a program that supplies Claude with additional tools, and its specialty is semantic code analysis, meaning analysis based on what code elements are and how they relate to one another.

*What it provides.* The marketplace listing names three capabilities: intelligent code understanding, refactoring suggestions and codebase navigation. All three are delivered through integration with the Language Server Protocol, the protocol by which development tools obtain language-specific information about code.

*Language coverage.* Serena supports over 30 programming languages. The listing names seven of them: Python, JavaScript, TypeScript, Java, Rust, Go and C++. It credits the Language Server Protocol integration with making Serena's code understanding precise.

*How the listing characterizes its approach.* Two further claims appear in the plugin's description. The first is that Serena offers "token-efficient codebase interaction"; tokens are the units of text that a language model reads and writes. The second is that the toolkit exploits the relational structure of code, and that this helps Claude work effectively on complex projects. Both statements are the listing's own descriptions of Serena, and the listing attaches no measurements to them.

*In brief.* Serena is a marketplace plugin and MCP server that analyzes code semantically, relies on the Language Server Protocol, and covers more than 30 languages.